**Old CA noted first, revoked last: swapping the CA behind a supplied MCP tunnel certificate**

When a Claude Enterprise MCP tunnel runs on a server certificate that you supplied, changing its certificate authority (CA) begins and ends with the old CA. You note its fingerprint at the outset and have it revoked at the very end. In between, you create the new CA, add it to the tunnel, deploy a certificate it signed, take the old certificate out of service, and then test the tunnel. This sequence is the procedure named "Replace the CA of your server certificate".